**Q: Which meeting controllers in the Zoom Meeting SDK work on every platform and have no sub-helpers to dig through?**

A: The singleton hierarchy guide for the Zoom Windows Meeting SDK, in the partner-built Zoom plugin of Anthropic's knowledge-work-plugins repository, lists twelve cross-platform leaves directly under `IMeetingService`. A leaf is an interface with nothing below it. They are `IMeetingAudioController`, `IMeetingShareController`, `IMeetingChatController`, `IMeetingRecordingController`, `IMeetingParticipantsController`, `IMeetingWaitingRoomController`, `IMeetingWebinarController`, `IMeetingRawArchivingController`, `IMeetingReminderController`, `IMeetingEncryptionController`, `IMeetingConfiguration` and `IListFactory`. The last is a utility, a factory for creating SDK list objects. Three other cross-platform controllers, `IMeetingVideoController`, `IMeetingBOController` and `IMeetingAICompanionController`, are not leaves because they have Level 3 helpers.